# Briefing: The Voluum Plugin for Claude

Voluum is a performance-marketing tracking and analytics platform. It has a listing in the Claude marketplace, at claude.com/marketplace/plugins/voluum, which summarizes the plugin in one line: "Manage and analyze your Voluum ad-tracking campaigns directly from Claude."

**What it does.** The listing describes four kinds of work, all of them carried out in natural language. A user can query campaigns, offers, landers and traffic sources, which are types of objects in Voluum. A user can also run reports and break them down, manage automation rules, and optimize paid-traffic campaigns.

**How it connects.** Access goes through the user's own Voluum OAuth login, OAuth being a standard way to authorize one application to act for a user in another. According to the listing, the plugin acts on the user's behalf against the live Voluum API.

**What it can create.** A tool is a named action that the plugin makes available to Claude. Six of the tools on the listing begin with `create_`:

- `create_affiliate_network`
- `create_campaign`
- `create_custom_column`
- `create_flow`
- `create_integration`
- `create_lander`

These names show that the plugin's tools go beyond reading data. They sit alongside the plugin's reporting and query abilities, and they run under the same Voluum login against the same live API.